**API keys tied to an account**

Admins of a Claude Console organization often want to see usage per account and confirm that keys are being used legitimately. Keys linked to an account make that easier: each one carries the permissions of its account and ends with it, either when the person leaves the organization or when the service account gets archived. The older workspace API keys still work, as a legacy choice. The account-linked types are the personal key, which acts as its creator, and the service account key.